One client of an insurance-quote chatbot company wants to supply its own storage bucket and encryption key, and its cloud engineer offers to provision both before Friday's call. The chatbot is built on Claude Models on Google Cloud (Anthropic managed), and the company offers Anthropic's safeguards to its clients.

The client should hold off. Under Enterprise Frontier Safeguards (EFS), setting up a customer's own bucket and key works differently on Claude Models on Google Cloud (Anthropic managed) and Claude Platform on AWS. The company that offers EFS asks its Anthropic account team for the steps before the customer creates anything.

The chatbot company therefore tells the engineer to create neither the bucket nor the key yet, writes to its account team for the steps, and lets the client begin once those steps have arrived.